**Q: I imported the wrong batch of history into Claude Desktop on 3P. How do I roll it back, and is that safe?**

In Claude Desktop on third-party (3P), go to **Settings > Import & export**, find the import under **Import history**, and click **Remove** next to it.

Check first, because **Remove** can't be undone. It deletes the sessions the import brought, along with anything you added to those sessions since. It can also delete the projects the import made and the designs and slide decks it brought. In Claude Desktop 20.24353.0 or later, a project in which you started a chat, a task, or a Code session is kept.